The activity types `org_claude_code_desktop_disabled` and `org_claude_code_desktop_enabled` belong to the Claude Compliance API and are returned by `GET /v1/compliance/activities`. They record that Claude Code Desktop was disabled or enabled for an organization. The corresponding objects, `OrgClaudeCodeDesktopDisabled` and `OrgClaudeCodeDesktopEnabled`, each contain an `actor` and two optional fields, `current_value` and `previous_value`, whose type is boolean or null.